**Pairwise blind comparison**

Pairwise blind comparison is an eval method for Claude-powered applications in which a judge model reads the input and two candidate outputs, then picks the better one, optionally against a short rubric. The candidates are typically the current system's output and a baseline's. With fuzzy quality criteria, it tends to be more accurate than scoring each side separately and subtracting, since judges compare two outputs better than they place one on an absolute scale. It fits comparative questions such as a migration or v1 vs v2.